Better embeddings for a given field generally come from models trained on more data, or on data drawn more closely from that field. A team that wants to embed engineering manuals for a Claude-based assistant can therefore ask each vendor how big the model's training set is and how well it matches that subject matter. Among the factors Anthropic lists for selecting an embeddings provider, this one is called dataset size and domain specificity.